**Q: When the Claude Academy course "AI Fluency for Creative Work" says to describe my practice, does that just mean describing my finished pieces?**

No, finished pieces are only part of it. The course divides a creative practice into three layers: Product, Process, and Performance. They line up with what you make, how you make it, and how you work, with Performance meaning your behavior as a working creator. Each layer runs its own Description and Discernment loop, in which you articulate that part of your practice and use the articulation to create explicit standards for evaluation. A description of your finished pieces covers Product, and Process and Performance each still need a loop of their own.